Getting Claude Opus 4.8 to reach for its tools more often can be done in the prompt. State the situations that call for a tool and the proper way to use it. For web search tools that the model keeps passing over, a clear description of why searching is needed and how to do it is the suggested adjustment. These explicit tool instructions work against the model's tendency to prefer reasoning over tool calls.